**`inferenceFoundryBaseUrl`**

`inferenceFoundryBaseUrl` arrived in Claude Desktop v2.110.0 (2026-09-15) as a setting for third-party (3P) deployments. It routes Azure AI Foundry requests through a gateway or proxy that you run, instead of the resource's own endpoint. The routing covers requests from Chat, Cowork, and Code. Its value is the same one that Claude Code's `ANTHROPIC_FOUNDRY_BASE_URL` takes.